To get other participants' video onto the screen, a web app listens for events, such as `peer-video-state-change`, and renders video in response. Calls such as starting video or audio are awaited. The Zoom plugin in Anthropic's knowledge-work-plugins repository lists these habits among its key insights for the Zoom Video SDK for Web, under the labels "Event-Driven" and "Async Everything", the second stating "All SDK operations are async, use await".

```javascript
await stream.startVideo();
await stream.startAudio();
client.on('connection-change', (payload) => {
  console.log('Connection state:', payload.state);
});
```